**How soon should the setup token for a Claude Enterprise MCP tunnel be revoked, and who can do it?**

Revoke it as soon as setup passes. With the **Setup token** option, the setup component uses the token to add its certificate authority (CA) through the tunnel certificate API, which is in beta. A running install has no need for the token.

Waiting carries a risk: until the token is revoked or expires, whoever holds it can add a CA to the tunnel or revoke one. Revocation happens in claude.ai, so ask an Owner (Owner or Primary Owner) to open the tunnel's page and revoke the token under **Setup tokens**.